A tutoring company wants a chat-channel message whenever someone adds, revises or retires one of its AI tutors. A developer tries it, makes an edit to a tutor, and sees no message appear.

Agent webhooks in Claude Managed Agents (beta) track the lifecycle of the agent resources in your workspace. The four events are `agent.created`, `agent.updated`, `agent.archived` and `agent.deleted`. They are distinct from the agent events delivered on a session's event stream, so they describe the tutor resource itself and not a lesson in progress.

The silent edit is consistent with how `agent.updated` works. It fires when a new version of the agent is published, and updates that do not create a new version do not trigger it. The channel message should be worded as "new version published", and the developer can test it by publishing a new version.